How does a developer ask for deeper or shallower reasoning after dropping the token budget from a Claude API request? With adaptive thinking, where Claude decides how much to think, depth is guided by a named level such as `high` in place of a token count. The old `budget_tokens` figure shouldn't be mapped onto that level. Take the recommended levels as a starting point and let your own evaluations choose between them. The level goes in `output_config.effort` (Java and PHP: `outputConfig.effort`; C# and Go: `OutputConfig.Effort`), shown here in Python for Claude Opus 5.6 with an example value:

```python
client = anthropic.Anthropic()

client.messages.create(
    model="claude-opus-5-6",
    max_tokens=16000,
    thinking={"type": "adaptive"},
    output_config={"effort": "high"},
    messages=[{"role": "user", "content": "..."}],
)
```